**Re-injecting a tool definition without calling `tools/list` again**

An extra `tools/list` round trip to a Model Context Protocol (MCP) server is unnecessary when the host only wants to put a previously fetched tool definition back in front of the model. The host avoids it by memoizing each definition on its own side after the first fetch. What the host has stored and what the model's context holds at the moment are two distinct things. For hosts using progressive discovery (loading definitions on demand), this guideline is named "cache tool definitions".